**A config file value that looks right and isn't**

In the settings for a genealogy-chart agent, a developer on macOS typed `~/workspace` as the folder where the agent should work. He made that folder in his home directory because the read-only root volume on macOS doesn't allow `/workspace` to be created.

The location is correct, but the spelling needs to change. The SDK for self-hosted Claude Managed Agents workers (beta, header `managed-agents-2026-04-01`) doesn't expand `~` in the working directory path. He should ask the shell for the full path:

```bash
echo ~/workspace
```

If that prints `/Users/mateo/workspace`, that string becomes the `workdir` value of the Python SDK's `EnvironmentWorker`, in place of `/workspace`:

```python
worker = EnvironmentWorker(
    client,
    environment_id=environment_id,
    environment_key=environment_key,
    workdir="/Users/mateo/workspace",
)
```

Here `client` is an `AsyncAnthropic` client authenticated with the environment key. The directory must already exist when the worker starts.